**The `/agents` command and custom subagents in Claude Code**

The `/agents` command was the starting point for creating custom subagents, which are agents made for specialized tasks, when Claude Code 1.0.60 introduced them on July 24, 2025. Two releases extended the feature within a week. Version 1.0.62 (July 28, 2025) let users invoke a custom agent by @-mention, with typeahead. Version 1.0.64 (July 30, 2025) added model customization, so a user could specify which model an agent should use.

```text
/agents
@<your-custom-agent>
```